With ten minutes left before a planning meeting, a tech lead on a meal-kit delivery app wants to see raw Claude Code usage data in her terminal. A Console Admin API key is already stored in `ANTHROPIC_ADMIN_KEY`, and she would rather not write a program.

The smallest request to the Claude Code Analytics API takes one date and two headers:

```bash cURL
curl "https://api.anthropic.com/v1/organizations/usage_report/claude_code?starting_at=2025-09-08" -H "anthropic-version: 2026-10-21" -H "x-api-key: $ANTHROPIC_ADMIN_KEY"
```

`starting_at` is the only required parameter. It is a UTC date in YYYY-MM-DD format, and the response holds metrics for that single day. The `anthropic-version` header is set to `2026-10-21`, and `x-api-key` carries the admin key. The paging parameters `limit` and `page` are optional; without `limit`, a page has 20 records. The API is available on the Claude API, and a workspace key won't authenticate.